Walter, a retired teacher, wants the Claude app on his iPhone to help with texts to his grandchildren and with his list of appointments. He hesitates because he expects an unfamiliar way of hooking everything together.

Claude's connection to iOS apps works through the device's built-in sharing and permission systems, the same secure methods he already uses with any iPhone app. For a text or email, Claude drafts the content and uses the sharing system, so no permission is required. For reading his calendar, Claude requests permission, and he can adjust that access at any time in Settings > Claude.

The feature is supported on all Claude plans and works with Messages, Mail, Calendar, Maps, Reminders, and Location Services, as well as compatible third-party apps. Members of Team or Enterprise plans can't access the location tool at this time.